**Q: If AI wrote most of a feature and it breaks after release, surely I'm only on the hook for the parts I wrote myself?**

Not according to the 4D Framework for AI Fluency, taught in Claude Academy's AI Fluency for Builders course. Its Diligence competency means owning the final result fully, regardless of AI's role. Whether AI contributed one line or most of the feature, the result is yours.

For builders, Diligence covers questions about responsibility, testing, and accountability for what they ship. It belongs to the framework's outer loop together with Delegation, which is deciding what AI handles and what stays with you. The outer loop guides the bigger decisions about when and how to use AI.